**Q: We're a Google Cloud shop, with some GitHub Actions in the mix. Will either work as the identity for an MCP tunnel stack?**

Yes. Google Cloud and GitHub Actions are both examples of identity providers that an MCP tunnel stack can present tokens from for programmatic access, along with a Kubernetes cluster and AWS IAM. Programmatic access uses Workload Identity Federation, so your organization needs a registered OIDC issuer for whichever provider you pick. If there isn't one, register it in the Claude Console on the **Issuers** tab of the Workload identity page at `platform.claude.com/keys/workload-identity`. You also need a federation rule with the `workspace:manage_tunnels` scope and its service account in the tunnel's workspace. MCP tunnels on Claude Platform are in research preview.